**`progressToken` in an MCP request**

`progressToken` is the field that a Model Context Protocol (MCP) client adds to a request when it wants progress updates for that request. Under specification version 2026-07-28, the field belongs in the request metadata, which is the `_meta` object inside `params`:

```json
"params": {
  "_meta": {
    "progressToken": "abc123"
  }
}
```

This fragment shows only the token. A real request MUST also carry the required `_meta` fields.